Preinstalling Claude Code on a Linux host for Claude Desktop's SSH remote sessions starts with fetching the program, plus a manifest and signature to verify it with. The manifest URLs depend only on the version, stored here in `CODE`, while the program's URL also contains the build, stored in `CODE_BUILD`. This example picks `linux-x64-musl`, for an x86_64 host where `ldd --version` names musl. Run the commands on a Linux machine in an empty folder; all three URLs sit under `https://downloads.claude.ai/claude-code-releases/`.

```bash
CODE="<Claude Code version>"
CODE_BUILD=linux-x64-musl
curl -fsSLO "https://downloads.claude.ai/claude-code-releases/$CODE/manifest.json"
curl -fsSLO "https://downloads.claude.ai/claude-code-releases/$CODE/manifest.json.sig"
curl -fsSL -o claude "https://downloads.claude.ai/claude-code-releases/$CODE/$CODE_BUILD/claude"
```